`reason` on the Claude Compliance API activity `claude_artifact_connector_share_revoked` explains why a connector (MCP server) share on an artifact ended. `withdrawn`: an editor of the artifact or the sharing member withdrew it. `replaced`: a newer share of a same-named connector on the artifact took its place, from another member or from the same member after connecting the connector again. `sharer_lost_edit_access`: the sharer can view but no longer edit; this is recorded when the artifact is next opened, possibly later than the change. `unspecified` is never emitted. Values may be added, and unrecognized ones should be treated as `withdrawn`.